**Matching a tag key setting change to its action value**

A tag key for Claude projects can have several settings altered, and the Compliance API feed (`GET /v1/compliance/activities`) labels each alteration differently. Moving the key from taking any value to taking only listed values, or back, is `allowed_values_changed`. Changing whether new projects ask for a value is `prompt_on_new_projects_updated`. A change to whether the key is permitted on chats and sessions is `allow_on_chats_and_sessions_updated`, while a change to whether it is mandatory there is `require_on_chats_and_sessions_updated`. These labels are values of `action` on the `claude_project_tag_key_updated` activity.